**Q: So my Linux bot recorded a Zoom Video SDK session and now I have a file of raw audio. I'd like an MP3 out of it. Is there a known command for that?**

There is. The Video SDK Linux guide in the Zoom plugin (partner-built/zoom-plugin in anthropics/knowledge-work-plugins) converts captured raw PCM audio to MP3 with ffmpeg:

```bash
ffmpeg -f s16le -ar 32000 -i output.pcm output.mp3
```

The command reads the raw capture from `output.pcm` and writes the result to `output.mp3`. The guide gives it alongside its raw audio capture example, in which `GetBuffer()` on the `AudioRawData` object received by `onMixedAudioRawDataReceived` returns 16-bit PCM.